A tutoring app starts homework chats on Claude Sonnet 5.5 and hands hard ones to Claude Opus 5.5. The developer assumes Claude Opus 5.5 accepts the earlier reasoning without inspection, since a different model wrote it, and so tidies up the student's opening message during the handoff.

Preserved thinking on the Claude API does not work that way. Each `thinking` block has a `signature` recording the model that produced it and the conversation before it, and the prefix check verifies that this earlier conversation is unchanged. A model able to read another model's block runs that check on it too. As observed on 2026-10-14, a Claude Sonnet 5.5 or Claude Haiku 5.5 block replayed to Claude Opus 5.5 reported `[]`, meaning no findings, on an unchanged history. After an edit to the first user message, the block was dropped with `prefix_binding_mismatch`. The handoff should pass the student's message along untouched.